PaperOffice says its plugin in the Claude marketplace supplies more than 300 tools, which it presents as "a complete documents operations layer" for Claude. The company also sums up how the work is split between the two sides: "Claude provides the intelligence. PaperOffice provides the document infrastructure behind it." Both the tool count and this description are PaperOffice's own claims about its document management plugin.